A plain checkmark sits beside each change that sped up a fitness-plan generator on the Claude API. Weeks later, nobody remembers that one of them raised the price per plan and another shaved a little off the eval score.

A measured latency search records more than the checkmark. Whenever a change is marked "kept", meaning it did its job against the baseline (the current setup), the record notes whether it costs quality or money. A kept change that costs either one is called a trade.

The label decides how the change is tested next. When combinations of changes are built, all kept changes that aren't trades are switched on together, and each trade is then added to that set in turn. For this app, the pricier change and the lower-scoring change are both trades, each added separately.